**Q: I keep seeing "dynamic filtering" mentioned alongside Claude's web tools. Is that some search operator I type into the query?**

It is not a query operator. Dynamic filtering uses code execution, Claude's sandboxed way of running code, to filter results before they reach the context window. Support for it arrived on the Claude API on February 17, 2026 for both the web search tool and the web fetch tool. The stated benefits were better performance and reduced token cost, since the results are narrowed down before they take up room in context. A related pricing change landed the same day: code execution became free when used with web search or web fetch, while standalone use has its own pricing.